**Q: How do I add one Plugin to a Claude Tag Bundle without wiping the others?**

Read the current list, add your identifier to it, and send the whole list back. In Anthropic's beta Organization API, Get Bundle Plugins returns the identifiers of the Plugins a Bundle holds, and Update Bundle Plugins replaces them:

```
GET  /v1/organizations/claude_tag/bundles/{bundle_id}/plugins
POST /v1/organizations/claude_tag/bundles/{bundle_id}/plugins
```

The `plugin_ids` field replaces the entire list, so sending only the new identifier would drop the rest. Null or an empty list clears the list, and leaving `plugin_ids` out changes nothing. Each Plugin that the update adds must be available to the organization, while a Plugin the Bundle already holds can always be kept. Updating a Bundle that is managed in claude.ai returns 400.